Sometimes a mobile callback lands in the phone's browser and the app never opens. The server behind that address should then throw the authorization code away and send the browser to an error page. This fallback belongs to the mobile app's own HTTPS redirect URI, one of two choices for finishing Sign in with Claude (beta) on the device that started it. The other choice, a local redirect URI, is available to desktop and CLI apps.